**Q: I switched on group mappings for our Claude organization and now I'm a plain User. I was the Owner doing the setup! How did that happen?**

You weren't in a group mapped to a high enough role. Group mappings take roles from group membership in your Identity Provider (IdP), and that includes the person doing the configuration. If that person isn't assigned to an IdP group mapped to an Admin or Owner role, their permissions are downgraded to User. It can happen in Claude and in Claude Console. To prevent it, add yourself to a group mapped to Owner (Claude) or Admin (Console) before saving the mappings.